As an organization keeps calling the Claude API over time, it may be granted more headroom without having asked for it. The reason is that the API places organizations on levels automatically, weighing their usage history and account standing, and each level comes with standard documented limits. Requesting higher limits is also an option for an organization that needs more. The level in question is called the usage tier.